**While adding a connector in Claude for Government, the tool listing step asked me to log in to our server. I did, and now I'm wondering: will all our members end up using my login?**

No. That sign-in belongs to tool discovery, the step where the connector wizard tries to list the MCP server's tools so you can set policy on them. The credential is used once, in your browser, for that probe, and it is never stored.

How members authenticate later is controlled separately by the **Authentication** choice on the Server step of the wizard. The options there are **None**, **Header (shared secret)**, **OAuth (members sign in)**, and **OAuth (pre-registered app)**.